Claude Opus 5.6 serves as the suggested first choice when a team builds a customer service agent on the Claude API. Model selection for support chat involves trade-offs among cost, accuracy and response time, and Claude Opus 5.6 balances all three. Its range extends to the most complex support scenarios, meaning those that require deep reasoning across long, multistep conversations. A team that finds its replies too slow can lower the effort level, and can try Claude Haiku 5.5 if that does not help enough.